**If my `confirm` simply returns `True`, does a human still get a final say somewhere?**

No. The computer toolset (beta, Python and TypeScript Claude SDKs) has no human approval step of its own, and the SDK asks no one. It runs every call that your `confirm` callable approves, so a callback that always approves lets everything through. Leaving `confirm` out has the same effect: every call runs, each click included. A driver can omit it only when `type`, `key`, and `hold_key` aren't implemented or `configs` turns them off.

A person is involved only when your callback asks one. This TypeScript example asks before every call, through your own `askUser()` function and `MyDesktop` driver class:

```typescript
const desktop = new MyDesktop(display, {
  confirm: (ctx) => askUser(`Allow the "${ctx.member}" tool?`)
});
```